To report coding work in a daily standup without listing it by hand, a user of Anthropic's Engineering plugin can connect source control. With that connection in place, Claude is told to fetch recent commits, collect the pull requests that were opened, reviewed or merged, and give a high-level summary of the code changes. These directions come from the `/standup` skill in the `anthropics/knowledge-work-plugins` repository, and they apply only when the connector is present.